**Claude Tag got a 403 starting with `request blocked: no rule`. Meaning?**

That reason has more than one cause, so check both the channel and the host.

It can mean Claude can't use a federated connection (a gateway, AWS role, Google Cloud identity, or authorization server connected through **Federated agent access**) in the current channel. That applies to channels that include a Slack guest, are shared with another company, or are shared across workspaces in an Enterprise Grid. Asking from a channel that has no guests and isn't shared avoids that cause.

The same `no rule` reason also appears when the host Claude tried to reach isn't allowed. Messages beginning "request blocked" are deliberate refusals, so retrying the same request won't help.